**Unit-of-measure conflicts in data-consolidate**

The `data-consolidate` skill of the Claude for Manufacturing plugin tells Claude to detect unit-of-measure columns and to treat a conflict, such as each versus box of twelve or inches versus millimetres, as an integrity flag on the row. The flag is carried on the dataset and named in the report. For the affected key, Claude is to refuse a single total, report each quantity in its own unit and compute no conversion. The skill's reasoning is that what a `box12` holds is a fact from the plant, not an inference.